**`/list-agents` under Remote Control: withheld details**

`/list-agents` lists the sessions Claude can reach in Claude Code, and it shows less about your local sessions while the current session is connected to Remote Control. Each local session's working directory is left out. Any session name that Claude Code can't attribute to a person is left out too, so a row with no name left reads `(unnamed session)`. Output that lists anything ends with a note saying details were withheld. What Claude itself sees when it looks for a session to message does not change.